**Q: What would a well-built weather tool for Claude look like? I'm using Python on Vertex AI, and I mostly want to know the structure.**

The Claude Academy course on Claude with Google Cloud's Vertex AI has an example called `get_weather`. It is a tool function, a plain Python function that runs when Claude determines it needs extra information. Its structure has two steps. First, it checks the location and raises a `ValueError` if the location is empty. Otherwise, it calls a weather API and returns JSON.

That first step illustrates two best practices together: validating inputs and providing a clear error message. Claude sees the exact error text when a call fails, so a message like "Location cannot be empty" might lead it to retry with a proper location value.